**Q: I put a REVIEW.md in `app/Tests/` and Code Review ignores it, yet the one in `integration-tests/` works. What's going on?**

Claude Code's Code Review has a list of test, example, generated-code and third-party subdirectory names, and it skips any `REVIEW.md` in or below a subdirectory on that list. Each name matches a whole subdirectory name at any depth, ignoring case. `Tests` matches the listed name `tests`, so that file is skipped. `integration-tests` isn't a whole-name match, so it isn't excluded.

Move the checks for `app/Tests/` into the root `REVIEW.md`, or into a parent subdirectory's `REVIEW.md` that Code Review reads, such as one in `app/`. Subdirectory files apply on a protected branch, so protect your default branch before relying on them.